A nightly script at a survey-analysis company is supposed to fetch Anthropic's list used when bringing new business customers into its safeguards program. The product runs on Claude Models on Google Cloud (Anthropic managed), and the developer can't tell which organization the script should call from.

The file is the eligibility list for Enterprise Frontier Safeguards (EFS), part of onboarding a customer. For a company on Claude Models on Google Cloud (Anthropic managed) or Claude Platform on AWS, the API download comes from a Claude Platform organization. That organization has to meet two conditions together: it is approved to offer EFS, and it has accepted the EFS terms. Approval without accepted terms isn't enough. The developer should therefore point the script at a Claude Platform organization that satisfies both. If the company has none, its Anthropic account team can send the file.